# Test plan: what a service built on the SDK message thread helper should send

These checks capture outgoing Messages API requests from a TypeScript service that uses the SDK thread helper for message threads (beta). A thread stores the conversation on the server, and a replay is a new create request that resends all of it.

**Test 1: first and second turns.** Both requests must include the `message-threads-2026-08-12` beta header without the service setting it. The first creates the thread. The second has only the new messages, omits `system` and `tools`, and contains:

```json
"thread": {"type": "continue", "previous_message_id": "<previous id>"}
```

**Test 2: cache breakpoints.** Put `cache_control` on a message in turn 1, then call `thread.fork()` to copy the thread and send a turn on the copy. That first forked request resends earlier turns with their breakpoints left out, as a replay does. Expect the newest messages, `system`, `tools` and the top-level `cache_control` to match what the service supplied.

**Test 3: async tools in a replay.** Send a `tool_result` block with `status: "running"`, send a later block for the same call, and then force a replay. Both blocks must reappear as they were originally sent.

**Test 4: summary-only restart.** This covers the service's own code after compaction at a token threshold (available with threads on the Claude API, Claude Platform on AWS and Claude in Microsoft Foundry). The service must first confirm that the compaction block's `content` is not `null`. It then starts a new thread from `thread.params`, with `messages` set to one `assistant` message that holds only the block.

**Test 5: refused summary.** Simulate a response that has a compaction block and `stop_reason: "refusal"`. The helper takes back the messages passed to that call, so the service's next request must include them again.